Priya runs operations for a furniture retailer. Her team's Claude Tag sessions need to look up orders in an internal service that demands a key, and she wants a script to set up that access.

The Claude API has a beta endpoint for this, Create Bundle Credential. It adds a credential, a secret for an outside service, to a Claude Tag Bundle, and sessions that use the Bundle then get the credential added to matching requests. The method is POST, and the path carries the Bundle's identifier, which starts with `capp_`.

```bash
curl https://api.anthropic.com/v1/organizations/claude_tag/bundles/$BUNDLE_ID/credentials \
  -H 'Content-Type: application/json' \
  -H 'anthropic-version: 2026-10-21' \
  -H 'anthropic-beta: experimental-claude-tag-2026-10-21' \
  -H "Authorization: Bearer $ANTHROPIC_API_KEY" \
  -d '{
    "display_name": "Orders service",
    "allowed_hosts": ["orders.example.com"],
    "auth": {"type": "bearer",
      "headers": [{"name": "X-Api-Key", "value": "abc123"}]}
  }'
```

Priya sets `BUNDLE_ID` to her `capp_` value before running it.